To get code changes reviewed in Claude Code, a developer can simply ask in ordinary words, with a request like "What's wrong with my changes?", "Review my code" or "Check for security issues". The same job has a dedicated command:

```
/coderabbit:review
```

Both routes belong to CodeRabbit, the AI-powered code review plugin in the Claude marketplace, and are the usage methods that its listing describes.